**Which Anthropic SDK calls let me look at a tool's output before it goes back to Claude? We have Python, TypeScript, and C# agents.**

Two of your three have such a call in the beta tool runner. Python offers `runner.generate_tool_call_response()` and TypeScript offers `runner.generateToolResponse()`. Called inside the loop, each returns the tool results so that you can check them for errors before the runner sends them, for example to stop execution early or apply custom error handling.

C# exposes no hook for inspecting the result. What you can control there is the error content: throw `BetaToolError` from inside the tool body, and the runner builds a `tool_result` with `is_error: true` that carries the content you supplied.